An esports coach's analysis bot logged 40 Claude responses during one session. Its developer divided 30 tool requests by 40, got 0.75, and concluded that Claude never asks for several lookups at once.

The divisor was wrong. The check for parallel tool use on the Claude Messages API, where one response may hold multiple `tool_use` blocks, is the average number of tool calls per tool-calling message. It takes the total count of `tool_use` blocks and divides it by the number of responses containing at least one such block. Text-only responses are left out.

In this log, only 12 of the 40 responses called a tool, so the average is 30 / 12 = 2.5. A value greater than 1.0 is what working parallel calls should produce. An average of exactly 1.0 would mean every tool-calling response held a single call.